Mem, the AI notebook in the Claude Marketplace, illustrates its Claude integration with three example prompts on its listing. They read: "Search my notes for pricing strategy and validate our thinking with research," "Create a note from this chat and add it to our GTM collection," and "List all open tasks from this week's notes and add to my to-do list."